The CTO of a small software firm has few engineers to spare. She wants to add an AI model through a cloud provider, and she worries about setup effort and about being stuck on an old model later.

Kodif, a small customer support automation company, went through this with Claude in Amazon Bedrock on AWS. According to Anthropic's case study, the implementation was straightforward and required minimal engineering resources. "It's just as easy as hitting the API," said co-founder and CEO Chyngyz Dzhumanazarov.

On staying current, Amazon Bedrock's infrastructure lets Kodif rapidly test and implement new Claude models as they are released. Kodif also reported a third benefit: the security and reliability of Claude in Amazon Bedrock proved essential for serving its clients in industries where data protection is paramount.